Halfway through a chat message asking a colleague to send over "Anthropic's public key file", an engineer at a car-wash franchise's software team learns that one request returns the keys.

The Access Transparency transparency log (beta) serves the keys that verify its signed checkpoints through the Compliance API. Use a Compliance Access Key with the `read:compliance_activities` scope; a parent-organization key must also pass `organization_id`.

```bash
curl --fail-with-body -sS \
  "https://api.anthropic.com/v1/compliance/transparency_log/keys" \
  -H "x-api-key: $ANTHROPIC_COMPLIANCE_ACCESS_KEY" \
  -H "anthropic-version: 2026-10-21"
```

The JSON response has three top-level fields: `type`, always `transparency_log_keys`; `origin`, which is informational; and the `log_keys` array. Each entry holds `verifier_key` in the form `<origin>+<key_hash>+<base64 key>`, plus `key_hash`, `fingerprint`, `algorithm` and `public_key`, a base64 DER `SubjectPublicKeyInfo`. Until the organization's first Access Transparency event after enablement creates the log, the request returns `404`.